`bedrock-agentcore`, `boto3`, `PyGithub` and `aws-cdk` are listed as critical third-party dependencies of the archived riv2025-long-horizon-coding-agent-demo repository, alongside `claude-agent-sdk`. `bedrock-agentcore` provides the AWS Bedrock AgentCore runtime, including `BedrockAgentCoreApp` and `PingStatus`. `boto3` (>=1.28.0) makes all AWS API calls, covering CloudWatch, SSM, Secrets Manager and CloudFormation. `PyGithub` (>=2.8.1) manages issues, labels, comments and reactions. `aws-cdk` is a globally installed npm CLI that the agent uses for infrastructure tests with `cdk synth/test`.